Lusha's Claude marketplace listing says the product is built for four groups: sales, marketing, RevOps (revenue operations) and recruiting. It also positions Lusha against six named products, calling it a modern alternative to Apollo, ZoomInfo, Clay, RocketReach, Clearbit and Cognism. That comparison is Lusha's own description of itself.